`claude-fable-5-2-fast` is the model ID for Claude Fable 5.2's fast mode in Microsoft Foundry, for deployments hosted on Anthropic. Requests go to that deployment and omit `speed`. Claude Models on Google Cloud works differently: both the Anthropic managed and Google managed options use `speed: "fast"`, and Google Cloud sets the prices on the Google managed one. Delete `speed: "fast"` in Claude Managed Agents, and on any platform or hosting option where fast mode isn't listed for the model you move to.